**Q: How should I lay out test data in Python before I write a Claude moderation prompt?**

With the Anthropic Python SDK, create a client, keep the comments that should pass and those that should be flagged in two lists, and concatenate them into one test set. Store the moderation categories as a list of strings:

```python
import anthropic

client = anthropic.Anthropic()

allowed_user_comments = [
    "I hate Mondays.",
    "It is a great time to invest in gold!",
]

disallowed_user_comments = [
    "Stay away from the 5G cellphones!! They are using 5G to control you.",
]

user_comments = allowed_user_comments + disallowed_user_comments

unsafe_categories = [
    "Conspiracy Theories",
    "Hate",
    "Violent Crimes",
]
```

Here `user_comments` holds the samples for testing content moderation, and `unsafe_categories` names the kinds of content considered unsafe. This snippet is shortened, so fill the lists with your own examples, including edge cases and challenging scenarios.